**From three stages to two snapshot files**

The files `referrals.adjudicated.json` and `referrals.final.json` are produced when `scripts/apply-stages.js` merges what an investigation workflow returned. That workflow moves through Detect, then Adjudicate, then Synthesize, and it is defined in `workflows/investigate.js` as a Claude Code dynamic Workflow. Coordinating all of this, without performing any of the calculations, is the job of the entry `SKILL.md` of the fraud-detection skill in Anthropic's anthropics/healthcare GitHub repository.